**Zoom Chatbot API card with several buttons. What's the flow from sending the card to handling a click?**

It takes three steps, as laid out in the button-actions example from the team-chat skill of the Zoom plugin, found in Anthropic's knowledge-work-plugins repository on GitHub:

1. Your app sends a message card containing `actions.items[]`, and every button in that list carries its own unique `value`.
2. A user clicks one of the buttons, and Zoom sends `interactive_message_actions` to your app's webhook.
3. Your handler reads the `value` and routes the click on that basis.

The `value` links the first step to the last one. Because the handler chooses its route from that field, each button needs a `value` that differs from the others.